**Where do the API keys I give Claude Tag actually live? In the proxy? In the sandbox where Claude works?**

Neither. Credentials you provision for Claude Tag are kept in a separate credential store, not in the proxy itself, and they aren't placed in the session's sandbox. Agent Proxy, the network layer between the sandbox and any external host, fetches them when needed. When an outbound request matches a rule, Agent Proxy retrieves the credential from the store and injects it at request time. The injection happens at the boundary, outside the sandbox, so the request reaches your system with the credential attached even though the stored credential was never put where Claude runs the task.